A hotel-booking chatbot team typed its identity provider's address into its Claude Platform configuration from memory. The address opens fine in a browser, yet the chatbot's backend is refused every time it trades its identity token for Claude API access. The tokens name the same address, but with a slash at the end.

The slash is enough to break it. Workload Identity Federation requires the JWT's `iss` (issuer) claim to equal the registered `issuer_url` byte for byte. Scheme, port and any trailing slash all count, and one differing character fails verification with a `401` `authentication_error`.

Print the claim from the token that was actually sent:

```bash
jq -rR 'split(".")[1] | gsub("-";"+") | gsub("_";"/") | @base64d | fromjson | .iss' <<< "$JWT"
```

Compare that output character by character with the registered `issuer_url` and make the two identical.